**Q: With the Zoom Video SDK command channel on Linux, how do I choose between messaging everyone and messaging a single person?**

A: The first argument of `sendCommand` decides it. Passing `nullptr` broadcasts the command to all participants, and passing an `IZoomVideoSDKUser` pointer sends a targeted command to that one user. The Zoom plugin's Linux example wraps the two forms as `CommandHandler::SendToAll` and `CommandHandler::SendToUser`, both using the channel object returned by `getCmdChannel()`. Either form must be called from the GLib main thread.

```cpp
// in SendToAll: broadcast
ZoomVideoSDKErrors err = m_cmdChannel->sendCommand(nullptr, command.c_str());
```

```cpp
// in SendToUser: targeted
ZoomVideoSDKErrors err = m_cmdChannel->sendCommand(user, command.c_str());
```